Tomás is adding a cosmetics store's assistant and needs it to know the shopper's current cart, the page they are on, and the time. These change constantly, and he is unsure where in the request to put them.

The reference agents in Anthropic's commerce-agents repository put everything per request in a context message. The steps happen once per turn. The role's `build_dynamic_context(...)` renders the material. `context_message(...)` wraps it as a system-role message. The turn loop appends it to `messages` after the user's message, and it stays there for the rest of the conversation.

The clock inside it renders only to the hour, through `context_clock`. Placing this material in a message keeps the static system text and tool list unchanged, so their cache spans hold. On a model before 5.5, the same text goes in a second system block instead.